The model and effort check in a Claude API cost review records which model and which effort level the application uses. It then asks whether either was ever swept against an eval, meaning that alternatives were tested on the project's evaluation. The check also notes whether the model is a generation or two behind the current one in its tier, because moving up to the current model is a cost lever.